**Q: Surely any effort switch or added tool drags my cache hit numbers down, whenever I make it?**

Timing decided that in Anthropic's August 2026 triage-agent test on Claude Sonnet 5 with the 5-minute prompt cache. The test made two cache-breaking changes (a switch from low to default effort and one added tool) at different moments and measured cache reads as a share of prompt tokens:

| When the changes were made | Cache reads |
| --- | --- |
| No changes | 91% |
| First request after the first compaction | 91% |
| Request that triggered the first compaction | 86% |
| Mid-session | 85% |

Compaction summarizes a long context. Changes made just after it matched the unchanged sessions. One request earlier, the summarization pass wrote the 81,000-token context to the cache instead of reading it.